Wen, a backend developer at a travel agency, is moving an itinerary tool from Claude Sonnet 4.6 to the newer Sonnet. Her requests say nothing about thinking, and she asks whether leaving it unmentioned means that it stays off.

It does not. In Claude Sonnet 5, adaptive thinking is on by default. Adaptive thinking is the model's thinking mode, and a default is what applies when a request does not specify otherwise. Wen does not have to turn it on, and she should not assume that silence in her requests disables it. Anthropic flags this point in its changelog for developers migrating from Sonnet 4.6 to Sonnet 5, so it belongs on her migration checklist before she switches the tool to `claude-sonnet-5`.